A podcast producer has a folder of finished interview recordings and wants their text back in a form her website can load. Nothing is live; every episode already exists as a file.

Her case matches the Scribe Transcription Pipeline use case in the partner-built Zoom plugin for Claude, kept in the GitHub repository anthropics/knowledge-work-plugins. It says to use Zoom AI Services Scribe when two things hold: the input is already a file or a storage object, and the output should be a transcript JSON payload or transcript files. The producer's interviews meet the first condition because they are stored recordings, and her website's need for structured text meets the second. Had she wanted text from a meeting's media stream while it was happening, the use case would send her to the plugin's `rtms` skill instead.